People on Claude's Pro, Max, or Ultra plans have nothing to turn on before an MCP server can pass Claude skills along with its tools. Skills are instructions for handling a task well, and on those three plans their delivery is already active by default, without any toggle to configure. The feature that works this way is Skills over MCP, which the Claude changelog lists as generally available.